**Q: Two token numbers in one request confuse me. Can `budget_tokens` just equal `max_tokens` on Claude Haiku 4.5 so I only track one?**

No, the budget has to be strictly lower. The two numbers do different jobs in extended thinking, the deprecated fixed-budget mode of the Claude Messages API.

`budget_tokens` is a target for reasoning. Claude Haiku 4.5 can finish thinking well short of it, and it isn't a cap. `max_tokens` is the only hard limit on the request.

Two rules bound the budget: it must be at least 1,024 tokens, and it must be less than `max_tokens` so that the answer has room. A pairing such as `max_tokens=8000` with a budget of 5,000 satisfies both, while 8,000 with 8,000 breaks the second rule.